A developer deciding how an MCP client will reach an MCP server under Model Context Protocol revision 2026-07-28 can pick from two standard options or build something else. Exchanging messages with a client-launched subprocess over its standard streams is the stdio transport. Sending each message as an HTTP POST to one endpoint is the Streamable HTTP transport. Any other mechanism that a client and server implement for their own needs is a custom transport, which the protocol permits.